**`mcpInstructions` in the TypeScript Agent SDK's `getContextUsage()` response**

`mcpInstructions` splits the tokens of MCP server instructions (usage notes that connected servers supply) by server. It requires Agent SDK v0.3.304 or later.

```typescript
mcpInstructions?: {
  serverName: string;
  tokens: number;
}[];
```

The array has one entry for each connected MCP server that supplies instructions and is empty when none does. Each `tokens` value is an estimate, and together they add up to the `tokens` of the `mcp_instructions` row in `categories`. `serverName` matches the `name` that `mcpServerStatus()` reports for the server.